Claude Cowork's automation is what appeals to HubSpot's Marketing team, according to Chloe Tambe, HubSpot's Director of AI Transformation. Tambe explained that the team has hundreds of marketers doing very different jobs and that their administrative load is real. In Tambe's words, "Cowork gives us the ability to schedule and run tasks even when people are offline, taking busywork off their plates so they can focus on actually being marketers."